**Q: We run some Claude traffic on Priority Tier, and I've always treated the cost report as our complete spend. But I can't find those charges. Is it a bug?**

It's expected behavior. Priority Tier has a different billing model, and its costs are left out of `/v1/organizations/cost_report` in the legacy Usage and Cost API for Claude Console organizations.

What you can track is Priority Tier usage, through `/v1/organizations/usage_report/messages`. Filter or group by `service_tier` and look for the value `priority`. Here is the filter form:

```bash
curl "https://api.anthropic.com/v1/organizations/usage_report/messages?\
starting_at=2025-01-01T00:00:00Z&\
ending_at=2025-01-08T00:00:00Z&\
service_tiers[]=priority&\
bucket_width=1d" \
  -H "anthropic-version: 2026-10-21" \
  -H "x-api-key: $ANTHROPIC_ADMIN_KEY"
```

`$ANTHROPIC_ADMIN_KEY` holds an Admin API credential, such as a Console Admin API key.